One short sentence is enough to set the Field monitor agent in Claude Managed Agents to work, because the lasting guidance is stored elsewhere. Sources, clustering rules, the definition of signal and the Notion output are all written below the frontmatter of `agent.md`. What starts a run is a single request, sent as a `user.message` event that the deployment lists under `initial_events`.

```yaml
initial_events:
  - type: user.message
    content:
      - type: text
        text: |-
          Run your scan for the past 7 days and write this week's digest.
```